# How to export your organization's data from Claude (Team and Enterprise)

An organization data export packages the conversation data and user data of a Claude organization. Only the Primary Owner of a Team or Enterprise plan can run one. Someone using Claude individually on a Free, Pro, Max, or Ultra plan uses the separate personal Claude data export.

**1. Start the export.** Use the Claude web app or Claude Desktop. Click your initials in the lower left corner, go to Organization settings > Data and privacy, and click the "Export Data" button.

**2. Watch your inbox.** Generating the export can involve a small delay. When processing finishes, a download link goes to the email address associated with your account.

**3. Sign in and download promptly.** The link works only while you are signed in to your account. It expires 24 hours after it's created, and it may work only once, so save the file as soon as the email arrives.

**4. Request a new link if needed.** When the link has expired or won't open, repeat the export process to receive another one.

**5. Unzip with care.** The export contains a list of the organization's artifacts with a link to each. In a large export, that list may be divided among several ZIP files. Extract every ZIP file into a folder of its own, since the parts may overwrite each other when they land in the same place. For three ZIP files, that means three separate folders.